**Pointing Claude Code's temporary files at another folder**

Priya maintains the build machines for a robotics lab. The default temporary folder on those machines sits on a tiny partition, and the lab expects tools to write scratch data to a larger disk. She wants Claude Code's working files to land there as well.

The environment variable `CLAUDE_CODE_TMPDIR` fits this job. Claude Code 2.1.5, released January 12, 2026, added it to override the temp directory used for internal temp files, and described it as useful for environments with custom temp directory requirements.

Priya sets the variable to her chosen directory before she starts Claude Code:

```bash
export CLAUDE_CODE_TMPDIR=/scratch/claude-tmp
claude
```

The path is her own example. Because the variable arrived in 2.1.5, she first runs `claude --version` on each machine to see which version is installed.